Claude Code, Anthropic's coding tool, helped a team "smaller than a soccer squad" rapidly prototype and iterate on a tool for citizen feedback, according to the team's testimonial on the Claude for Nonprofits page. The tool turns input from WhatsApp, voice notes and forms into traceable, clustered reports. Governments can then see aggregated suggestions along with the voices behind them.